The `fine-grained-tool-streaming-2025-05-14` beta header, which enables unbuffered streaming of tool input, cannot be combined with a computer use or browser use toolset entry. The Claude API rejects any request that sends both. To keep fine-grained tool streaming in such a request, remove the header and set `eager_input_streaming` to `true` on the user-defined tools that need it.